An architecture firm has just subscribed to Claude through its Google Cloud account, and Dmitri, the office IT lead, wants one laptop working before he touches the rest. He can't tell where the project details go.

The firm's service is Claude Models on Google Cloud (Anthropic managed), the Claude API operated by Anthropic and billed through Google Cloud. Claude Desktop on 3P, version 19.9903.0 or later, connects to it from an in-app configuration window.

Dmitri first sets up his authentication method on that laptop: in-app Google sign-in (which needs 19.28495.1 or later), gcloud sign-in, a credentials file or a helper script. He then opens **Developer > Configure Third-Party Inference…**. In the **Connection** section he sets **Inference provider** to **Claude Models on Google Cloud (Anthropic managed)** and fills in **Google Cloud project ID** and **Claude workspace ID**. The workspace ID is in the Claude Console under **Settings > Workspaces**.